Halfway through configuring a legal assistant, a paralegal was called away, and he now wonders whether he must begin again. The cold-start-interview skill of Anthropic's privacy-legal plugin, in the claude-for-legal repository, decides this from the state of the practice profile at `~/.claude/plugins/config/claude-for-legal/privacy-legal/CLAUDE.md`. When the file does not exist, the interview starts. When it contains `<!-- SETUP PAUSED AT: -->`, the skill has Claude greet the user and offer to resume from that section. When it has `[PLACEHOLDER]` markers but no pause comment, the template was never completed, so Claude offers to start fresh or to resume where the placeholders begin. A fully populated file counts as configured and is skipped unless `--redo` is given, and the skill calls for confirmation before overwriting a populated file when there is no `--redo`. If his file carries the pause comment, he can continue from there.